`configs/<profile>.json` and `credentials/<profile>.json` are the two files that make up an OAuth profile created by `ant auth login` in the Anthropic CLI. The first holds the profile's settings and the second holds its tokens. Both paths are relative to `$ANTHROPIC_CONFIG_DIR`, whose default is `~/.config/anthropic/` on Linux and macOS and `%APPDATA%\Anthropic` on Windows. On Linux and macOS with `XDG_CONFIG_HOME` set, `ant` uses `$XDG_CONFIG_HOME/anthropic`.